Five years of projections, Bull, Base and Bear scenarios, 20-30 rows of revenue by product and 15-20 rows of revenue by geography are the contents looked for in the financial model from Task 2, after confirming that the model is present and opens. The check happens ahead of report writing, in the input checklist of Task 5 of the initiating-coverage skill from Anthropic's financial-services repository.